Marisa administers the account that her small logistics software company uses to call Claude. A developer has asked her to enable a feature for the organization, and she is drafting an email to their Anthropic contact, expecting to wait for a reply.

If the feature is the Compliance API, she may not need to send that email. Anthropic's changelog entry "Compliance API is now self-serve" announced that the Compliance API is generally available and that admins can turn it on themselves in Claude Console, with no request to their Anthropic account team. The change covers admins of eligible standalone Claude API organizations and eligible Claude Platform on AWS organizations.

Provided her organization is one of those and is eligible, Marisa opens Claude Console, goes to the Compliance page, and turns on the Compliance API switch herself.